A copywriter is used to writing very short video prompts that just point at a labeled image. Moving to a cinematic one-shot job on Sora 2, he wonders whether the same minimal style still applies.

It does not, according to the QuickDesign skill in anthropics/claude-plugins-community. With Seedance R2V, the reference-to-video model, verbose descriptions dilute the reference. Sora 2 Image-to-Video (`sora2-i2v`) has no `@Image1` label to lean on, so the words describing the subject and the setting do carry weight.

The skill's advice is to keep a Sora 2 prompt "descriptive but tight". In practice he should open with a scene description covering subject, setting, lighting and mood, as the first line of the skill's skeleton shows:

```
<scene description with subject + setting + lighting + mood>.
```